**One turn, two ways: a build with and without async tools**

A user asks a coding agent on the Claude Messages API to build a project and then fix a typo in its README. The agent has two custom tools: `run_build`, which takes minutes, and `read_file`, which returns in seconds. In its first turn Claude calls both.

**With ordinary results.** The file is read almost instantly, but Claude doesn't see it yet. Claude receives none of a turn's tool results until the slowest call has returned, so the README edit is stuck behind the build.

**With async tools.** The application answers both calls right away. `read_file` gets its normal result, and `run_build` gets a `tool_result` with `status: "running"`, which leaves the call open so that the real outcome can follow when it's ready. Claude continues in the meantime. While the build runs, it can call the application's other tools, tell the user what is going on, and answer the user's next message.

The application also declares a `wait` tool, which Claude calls when nothing remains to do or say. Here the README still needs work, so Claude may call other tools instead of `wait`. The application answers those calls in the usual way. When the build completes, its result goes into whichever message the application sends next.

**Why `read_file` stays ordinary.** Async treatment suits tools that take minutes, such as builds, test runs and jobs on another system. A tool that returns in seconds is simpler with an ordinary result, because sending it later usually costs an extra request and a response.